How much space a drug gets in the competitive map from Anthropic's asset-comps skill (anthropics/life-sciences repository) depends on its level and status. Level 3 or 4 programs in development appear in the Pipeline table, while marketed ones and minor standard-of-care drugs get short "Other programs" bullets. Programs grouped in the Main rivals table share a paragraph per group. Remaining Level 1 and 2 drugs each receive a paragraph running from mechanism through efficacy, safety and limitations to a closing comparison with the subject drug, and three or more such Level 2 drugs trigger a comparison table. These rules shape the map's category sections.